**Annotated commit log: porting a recipe assistant from Claude Sonnet 4.6 to Claude Fable 5**

Each commit message records why the Messages API client changed.

**`remove thinking budget, off switch, and prefill`**
Claude Fable 5 and Claude Mythos 5 launched on June 9, 2026 with adaptive thinking as the only thinking mode. The commit deleted both of these request fragments:

```json
{"thinking": {"type": "enabled", "budget_tokens": 4000}}
```

```json
{"thinking": {"type": "disabled"}}
```

The first is a manual extended thinking budget, which returned a 400 error on these models. The second was not supported. The client also stopped prefilling the assistant turn with the words "Ingredients:", because assistant prefill returned a 400 error as well.

**`stop rewriting thinking blocks in history`**
A cleanup step edited every block before resending the conversation. On Claude Fable 5 and Claude Mythos 5, thinking blocks had to go back unchanged in multi-turn conversations on the same model. A debug view for full reasoning was dropped too, since the raw chain of thought was never returned.

**`recount prompt sizes`**
Both new models used the tokenizer that arrived with Claude Opus 4.7, and the same text came to roughly 30% more tokens than on models before Claude Opus 4.7. Multiplying old counts by 1.3 was rejected because the increase varied with content and workload shape. The new figures came from the token counting API with `model: "claude-fable-5"`.

**`upgrade web tools`**
The client moved to `web_search_20260318` and `web_fetch_20260318`, supported from June 11, 2026 with no beta header. Their `response_inclusion` parameter let the agent loop drop consumed result blocks from the API response.